`top_k`, `top_p` and `temperature` each cause an HTTP 400 from the Claude API when the request targets Claude Opus 5.6, Claude Sonnet 5.6, Claude Opus 5.5, Claude Opus 5, Claude Opus 4.8, Claude Opus 4.7, or Claude Fable 5, 5.1 or 5.2. One of these sampling parameters is enough to fail the call. A 400 is not retryable, so resending the same body fails again. The correction is to delete the parameter from the request.